A logistics startup has built its shipment assistant on Claude Managed Agents. The team now wants it to click through carrier websites and reschedule pickups, and a developer is searching for the setting that gives the agent a browser the company operates.

The feature that fits is the browser use tool, but it currently isn't available in Claude Managed Agents. It is offered through the Messages API, on select models such as Claude Opus 5.5, Claude Sonnet 5, and Claude Haiku 5.5. To use it, the team adds an entry with no `name` to the `tools` array of a Messages API request:

```json
{"type": "browser_toolset_20260801"}
```

The application then executes each call with its own browser automation. Model choice needs checking as well, because a `model` that doesn't support the toolset causes an `invalid_request_error` before Claude runs.